# Review notes: four managed hooks for Claude Desktop on 3P

An administrator proposed these hooks, which run at set points in a session, for deployment in Claude Code managed settings:

| # | Purpose | Proposed setup |
| - | - | - |
| 1 | Block pushes | Matcher `Bash`, `if` set to `Bash(git push *)` |
| 2 | Confirm file steps | `PreToolUse` on Claude's file tools, returns `ask` |
| 3 | Inspect shell output | `PostToolUse` on shell commands |
| 4 | Log subagent reports | `PostToolUse` on the `Agent` tool |

**Hook 1: change required.** In the Claude tab, a hook whose `if` names a shell command doesn't run. Remove `if`, leave `Bash` as the matcher, and move the test into the script, which should check `tool_input.command`. Any tool-name check in the script has to expect `mcp__workspace__bash`.

**Hook 2: approve, with a version note.** On Claude Desktop 20.10192.0 or later, `ask` for a file tool in the Claude tab gives the user an approval prompt containing the hook's reason. Devices on earlier versions refuse the step and ask nothing. A scheduled task running at its scheduled time has the step refused even on current versions.

**Hook 3: add a setting.** With Claude Desktop 20.24353.0 or later, a message sent while a shell command runs in a Code session can cause this hook to fire before the command ends, with no output to inspect. Set `CLAUDE_CODE_DISABLE_BACKGROUND_TASKS` to `1` in the `env` of the managed settings.

**Hook 4: doesn't meet its purpose in tasks.** There, a `PostToolUse` hook on `Agent` receives the subagent's start rather than its report, so the log would not contain reports.